# Briefing: Memory Store Attachments in `anthropic_beta_deployment`

**Subject.** The Anthropic Terraform provider, currently a public beta, manages an Anthropic organization and its Claude Managed Agents resources as code. Its `anthropic_beta_deployment` data source describes a deployment, meaning an agent configured with what it needs to run autonomously. Among the resources attached to a deployment's sessions, a memory store appears as `resources.memory_store`, which has three read-only string attributes.

**Which store is attached.** `memory_store_id` carries the ID of the store, in the form `memstore_...`. One ownership condition applies: the store has to belong to the caller's organization and to the caller's workspace.

**How it is mounted.** `access` gives the access mode of the mounted store. Only two values are available, `read_write` and `read_only`. The default mode is `read_write`. A store set to `read_only` is mounted as a read-only filesystem.

**What the agent is told.** `instructions` holds guidance for the agent on how to use this particular store. The guidance is per attachment, and it is rendered into the memory section of the system prompt. Its length is capped at 4096 characters.

**Reading the three together.** Each attribute answers a separate question about the attachment. The ID answers which store it is, the access mode answers whether the mount is read-write or read-only, and the instructions answer what text about the store reaches the system prompt. A person reviewing a deployment can confirm the `memstore_...` ID, check whether the mode is the `read_write` default or `read_only`, and then read the guidance of up to 4096 characters that the agent receives.